**Worked Example: One Launch, Four Claude Legal Plugins**

Suppose an in-house lawyer is supporting the launch of a newly named product that includes an AI feature from an outside vendor. Four plugins from Anthropic's *Claude for the legal industry* guide map to parts of that work.

The launch itself goes to Product Legal, described by Anthropic as "the connective tissue between a Product Review Doc and a launch." It reviews the launch against the company's framework, checks marketing claims for substantiation and triages "can we do this?" questions. It also learns what actually blocks a launch at that company.

The new name calls for trademark clearance, which IP Legal covers. The same plugin offers FTO (freedom-to-operate) triage, OSS (open-source software) compliance, IP clause review and invention intake screening, along with cease-and-desist drafting and response, DMCA takedowns and portfolio tracking. Anything that needs a specialist meets what Anthropic calls "loud guardrails."

For the AI feature, AI Governance Legal triages the use case against the company's governance tiers, runs an impact assessment, reviews the vendor's AI terms and checks whether the AI policy has kept pace with practice. It ships with a policy-starter skill that drafts a firm AI policy from published model policies.

The vendor agreement goes to Commercial Legal, which reviews vendor agreements, NDAs and SaaS subscriptions against the playbook the lawyer taught it. Sales-side and purchasing-side positions are separate, and here the company is the purchaser. The plugin also tracks renewals, routes escalations and translates findings for business stakeholders.